**Q: Honest beginner question: nobody watches my background job's output live, so why would I bother streaming Claude's long replies?**

Streaming is about the connection as well as the display. With a non-streaming Claude API request, the response arrives only when it is complete. Some networks might drop idle connections after a certain period, and the request can then fail or time out without any response from Anthropic.

For that reason, avoid pairing a large `max_tokens` value with a non-streaming call, and consider the streaming Messages API for longer-running requests, background jobs included.

Your job doesn't have to process events one by one. In the Anthropic TypeScript SDK, call `client.messages.stream()` and then `finalMessage()` on the stream to receive the complete message.